`keybindingFlavor` is a Claude Code setting added in version 2.1.238. Its default, `"classic"`, left key behaviour unchanged. Setting it to `"readline"` makes Ctrl+W in the prompt delete back to the previous whitespace, as in Bash.

```
keybindingFlavor: "readline"
```

Version 2.1.239 extended `"readline"` to match Bash for word keys: Alt+F and Ctrl/Option+→ stop at the end of the word, Alt+D deletes to the end of the word (Ctrl+Y pastes it back), and punctuation separates words.